**Which project tag endpoint lists my projects so I can get their IDs?**

None of them does. The project tag endpoints of the Admin API, in beta for eligible Claude Enterprise organizations, work with tags (labels such as `cost_code` set to `CC-4410`) but don't list claude.ai projects. You bring the ID from somewhere else, and the place depends on the kind of project.

A project in the new projects experience has an ID starting with `chan_`, which you can copy from its claude.ai URL. A classic project has an ID starting with `claude_proj_`, which comes from a CSV export in claude.ai, the Analytics API or the Compliance API. Work out which kind you have first.